# Design Note: A Model Details Panel Built on the Claude Models API

**Goal.** An internal dashboard shows one panel per Claude model. Each panel is filled from the Get a Model endpoint, `GET /v1/models/{model_id}`, which returns a `ModelInfo` object.

**Summary rows.** The endpoint's example response has these top-level fields: `id`, `capabilities`, `created_at`, `deprecated_at`, `display_name`, `lifecycle`, `line`, `max_input_tokens`, `max_tokens`, `retires_at` and `type`. The panel prints each as a row, with two exceptions. It leaves out `type`, which has the value `"model"`, and it gives `capabilities` a table of its own.

**Capability table.** The table has one row for each key that the example shows under `capabilities`: `async_tools`, `batch`, `citations`, `code_execution`, `context_management`, `effort`, `image_input`, `pdf_input`, `server_tools`, `structured_outputs` and `thinking`. A row displays the key's `supported` boolean.

**Expandable rows.** Some keys contain finer entries next to their overall `supported` flag. Expanding `context_management` reveals `clear_thinking_20251015`, `clear_tool_uses_20250919` and `compact_20260112`. Expanding `server_tools` reveals `code_execution` and `web_search`. Every one of these entries has a `supported` flag of its own. The name `code_execution` occurs both directly under `capabilities` and under `server_tools`, so the panel identifies rows by full path, such as `capabilities.server_tools.code_execution`, to keep the two separate.

**Error state.** When the request fails, the panel shows the HTTP status and, where present, the value of `error.details.error_code` from the body. The codes listed for Get a Model are `organization_on_hold` and `claude_code_key_creator_not_member`, each with status 400. A fallback message covers the general HTTP errors that any Claude API method can return.